To point an SDK client for Claude in Amazon Bedrock (the `bedrock-mantle` endpoint) at a region such as `us-east-1`, you have two direct options. One is in code: supply the region at client creation, for example `new AnthropicBedrockMantle({ awsRegion: "us-east-1" })` in TypeScript. The other is in the environment: set `AWS_REGION`. When both are missing, every SDK apart from Java makes one more attempt and looks at the environment variable `AWS_DEFAULT_REGION`.